A switch statement with a case for each known activity and a default branch that discards the rest will lose Security posture events. The request to `GET /v1/compliance/activities` in Anthropic's Compliance API can return them correctly, yet an `org_security_control_attestation_updated` activity with no matching case never leaves the handler. In an existing integration that reads the whole Activity Feed, the default branch should send the activity onward instead. The requirement, one of two checks for full-feed integrations, is to pass through any unrecognized activity `type`.